AWS credentials authenticate the example request for listing dreams on Claude Platform on AWS. Curl takes them through `--user "$AWS_ACCESS_KEY_ID:$AWS_SECRET_ACCESS_KEY"` and signs with `--aws-sigv4 "aws:amz:$AWS_REGION:aws-external-anthropic"`. Four headers go along: `x-amz-security-token: $AWS_SESSION_TOKEN`, `anthropic-workspace-id: $ANTHROPIC_AWS_WORKSPACE_ID`, `anthropic-version: 2026-10-21` and `anthropic-beta: dreaming-2026-04-21`. The target is the beta List Dreams endpoint at `https://aws-external-anthropic.$AWS_REGION.api.aws/v1/dreams`.